**I remember reading that Claude Code 2.1.259 started applying my `Read()` deny rules to Bash arguments. That's still how it behaved in the next release, right?**

No. Version 2.1.259 did make that change, but Claude Code 2.1.260 reverted it. Checking Bash arguments against `Read()` deny rules caused two problems. With a rule such as the one below, the command `npm run build` was denied in every permission mode:

```
Read(./**/build/**)
```

The second problem was that commands of the form `cd … && grep` triggered a permission prompt even in auto mode. If your builds were blocked or you saw those prompts on 2.1.259, that change is the one that 2.1.260 took back out.